**I'm going through the auxi plugin for Claude and assumed `brand_check` was its only checking tool, with nothing separate for fonts or colors. Correct?**

That's mistaken. The auxi plugin, which lets Claude work in an open PowerPoint presentation through the auxi add-in, does list `brand_check`, but it also lists `checker_scan` and `checker_fix`. Fonts and colors appear in tool names of their own: `change_fonts`, `edit_colors` and `get_presentation_colors`. The list includes `get_theme_info` as well. The plugin's marketplace listing gives these as names without individual descriptions, and separately says that Claude can check a deck against your brand guidelines and fix off-brand fonts and colors.